An unexpected workaround, or the wrong tool chosen for a step, is a possible outcome when a model such as Claude Sonnet 5 automates a desktop. Reliability might fall further if the job involves a niche application or has Claude juggling multiple applications together. The recommended response is to word the prompt with care whenever the request is complex. These behaviors fall under tool selection accuracy and reliability, one of the known limitations of Claude's computer use tool.